**Why does my Managed Agents work item say `stopping` instead of `stopped`?**

*I called the stop endpoint on a self-hosted session and expected it to be done right away. The state is `stopping`. Did something fail?*

Nothing failed; that is the default graceful path in self-hosted Claude Managed Agents (beta). A call to `POST /v1/environments/{environment_id}/work/{work_id}/stop` first puts the work item in `stopping`. The worker notices on its next lease heartbeat, the keep-alive it sends for claimed work. It then cancels the session's in-flight tool calls and confirms the shutdown. Only after that confirmation does the item change to `stopped`.

One exception affects the cancellation step: a Python SDK worker can't cancel a synchronous custom tool defined with `@beta_tool`.